**Image problems in a Claude Code conversation**

An image can cause trouble in Claude Code by being oversized or by failing to process, and both cases are categorized as request errors. For an image that could not be processed and got dropped from the conversation, the text is `API Error: an image in the conversation could not be processed and was removed`. For an oversized one, Claude Code shows `Image was too large`.